**Our billing tool needs human sign-off. Is a sidecar script in the agent's container good enough?**

*We self-host sandboxes for Claude Managed Agents (beta). The plan is to set the refund tool to `always_ask` and run its handler as a script in the same container. Any objection?*

Yes, move the handler. When a custom tool needs the `always_ask` or `auto` permission policy, serve it from a process that the sandbox has no way to reach. The policy only decides whether the model's call to the tool runs. It does nothing about code on the same host, and the agent's `bash` commands are such code. With your layout, a shell command could get at the refund script or its credentials directly, with the policy never involved.